A natural-language question about an M&A deal can be answered from nothing but that deal's own documents, with each answer citing the files it came from. Within the Intralinks DealCentre AI MCP server, which connects Claude to a user's deals on Intralinks' platform, the AI tool that does this is called "Ask Link."